Between 8 and 12 distinct risks, each described in 50-100 words, is the target when Claude assesses the risks facing a company under research. No category may be skipped, and four are named: macroeconomic and financial, each listed at 2-3 risks, industry/market at 3-4, and company-specific at 4-6. These numbers come from Step 6 (Risk Assessment) of Task 1, Company Research, in the initiating-coverage skill of Anthropic's financial-services GitHub repository.